**I'd like to try a Claude prompt cache refresh by hand from bash before wiring it into our app. What does the command look like?**

With the previous Messages API body saved as `last_request.json`, use `jq` to edit it and cURL to send it:

```bash
jq '.max_tokens = 0 | del(.stream)' last_request.json | \
  curl https://api.anthropic.com/v1/messages \
    -H "x-api-key: $ANTHROPIC_API_KEY" \
    -H "anthropic-version: 2026-10-21" \
    -H "content-type: application/json" \
    --data-binary @-
```

The filter sets `max_tokens` to 0 and deletes `stream`, since a `max_tokens: 0` request cannot stream. Match the original request's headers, adding its `anthropic-beta` header if it had one. Run the command within 4 minutes of that request's start so the 5-minute cache entry is renewed before it expires.